**Questions and answers: giving a Claude Managed Agent a GitHub repository (Ruby SDK)**

*How does a repository reach the agent?*
It is mounted as a session resource, an entry in the `resources` array of `client.beta.sessions.create`. The entry has `type: "github_repository"`, a `url`, a `mount_path` and an `authorization_token`, which is a GitHub token.

*What does the whole call look like?*
The agent, environment and vault must already exist. The call is in the SDK's `beta` namespace:

```ruby
session = client.beta.sessions.create(
  agent: agent.id,
  environment_id: environment.id,
  async_tools: {type: "enabled"},
  vault_ids: [vault.id],
  resources: [
    {
      type: "github_repository",
      url: "https://github.com/org/repo",
      mount_path: "/workspace/repo",
      authorization_token: "ghp_your_github_token"
    }
  ]
)
```

*Why are there both a vault and a token?*
They serve different connections. A vault stores credentials for MCP servers, the external tool servers an agent declares, and in this pattern it holds the GitHub MCP credential. The `authorization_token` belongs to the mounted repository and is written on the resource entry itself.

*Can the MCP credential go in the agent definition?*
No. The agent lists the server in `mcp_servers` with a type, name and URL and no auth, as in `{type: "url", name: "github", url: "https://api.githubcopilot.com/mcp/"}`. The credential arrives when a session passes `vault_ids: [vault.id]`. A Slack OAuth token would travel the same way.

*Is a session limited to one repository?*
No. Add a `github_repository` entry for each one. Every entry states its own `url`, `mount_path` and `authorization_token`, so a frontend can appear at `/workspace/frontend` and a backend at `/workspace/backend` in the same session.